**Decision Guide: Which Adverse Event Definition Belongs in the Protocol?**

This guide is for authors using `FDA-Clinical-Protocol-Template.md`, the NIH/FDA template in the clinical-trial-protocol skill of Anthropic's anthropics/healthcare GitHub repository.

**Where does the definition go?**
It goes in subsection 8.3.1, Definition of Adverse Events (AE). The serious category has its own place in 8.3.2, Definition of Serious Adverse Events (SAE). Their parent, Section 8.3, "Adverse Events and Serious Adverse Events," takes no text under its own heading.

**Is the trial a phase 2 or 3 IND or IDE study?**
IND stands for Investigational New Drug and IDE for Investigational Device Exemption, both Food and Drug Administration (FDA) applications. The template was written for these studies, and for that reason it uses FDA's definitions of AE and SAE. Its example AE text, offered as a guide to customize as needed, reads:

> Adverse event means any untoward medical occurrence associated with the use of an intervention in humans, whether or not considered intervention-related (21 CFR 312.32 (a)).

**Might a different AE definition fit better?**
For some studies it might. The template names two alternatives that may be more appropriate: the definition in the OHRP Guidance on Reviewing and Reporting Unanticipated Problems Involving Risks to Subjects or Others and Adverse Events, and the ICH GCP definition (International Conference on Harmonisation, Good Clinical Practice).

**Does choosing an alternative change what is reported under an IND?**
It does not. When a study is performed under an IND, FDA regulations require reporting based on the definition in 21 CFR 312.32 (a), regardless of the AE definition written into the protocol. The same holds for the SAE definition. An IND protocol that adopts the ICH GCP wording therefore still reports according to 21 CFR 312.32 (a).